**Q: My list of candidate calls after a reconnect includes plenty of old ones. How do I tell what's already settled?**

Apply these filters when reconnecting to a Claude Managed Agents session with async tools (beta, header `managed-agents-2026-04-01`):

1. Remove every call that has a result on the thread that made it.
2. Remove every built-in or MCP call that has a confirmation on the thread that made it.
3. Remove every call made by a `terminated` thread, since such a thread accepts no further input.

The confirmation rule names built-in and MCP calls only, because a custom tool call that you allowed still needs its result from you. A further filter removes calls of idle threads whose latest `session.thread_status_idle` event has `retries_exhausted`.